Reusing one phone number to verify a new Claude account takes an extra step when that number is already attached to an earlier account. Write to the Support team with the earlier account's email address on cc, and ask in that same message for the number to be released. This is the request to unlink the phone number, and it comes before deleting the old account.